During a code review, Hannah notices that a colleague's Terraform block for listing Anthropic tunnels names no beta flag at all. She assumes a beta feature needs one and is about to ask him to add it.

That request is unnecessary. The `anthropic_beta_tunnels` data source in the Anthropic Terraform provider, which is in public beta, always sends `mcp-tunnels-2026-06-22` in the `anthropic-beta` header. This block already carries it:

```hcl
data "anthropic_beta_tunnels" "all" {}
```

The optional `betas` argument, a List of String, is for extra header values. Whatever it holds is sent in addition to `mcp-tunnels-2026-06-22` and in addition to the `betas` set on the provider itself. So the header can draw on three places: the value that is always sent, the provider's `betas`, and the data source's own `betas`.